Developers who want a full Zoom meeting to run inside their own web or mobile app, keeping Zoom's interface and features, can do so with the Zoom Meeting SDK. Guidance for this task appears in Anthropic's knowledge-work-plugins GitHub repository, where the partner-built Zoom plugin carries a use-case page titled Embed Meetings. That page names zoom-meeting-sdk as the primary skill for the job.